Anthropic's Enterprise Frontier Safeguards give Uber three kinds of control, in the account of Uber's Chief Information Security Officer, Philip Martin: control of its data, of risk mitigation, and of the actions Uber decides to take after a safeguard is triggered. In the interview published October 13, 2026, he said the design made clear that Anthropic had heard Uber's feedback and had put Uber "in the driver's seat." He also said he thinks the two companies share a responsibility to make sure the models are used safely and effectively.